**How to find the right Zoom Chatbot API call to send, edit or delete a message**

These steps follow chatbot.md, the Chatbot API reference in the rest-api skill of the partner-built Zoom plugin for Claude.

1. Start from the base URL. The reference gives `https://api.zoom.us/v2` as the base for the Zoom Chatbot API, and each path below is added to it.

2. To send a chatbot message, use the operation whose ID is `sendChatbot`. It is a POST to `/im/chat/messages`, a path with no placeholders.

3. To change a message that already exists, use `editChatbotMessage`, a PUT to `/im/chat/messages/{message_id}`. The part in braces is a placeholder for the message's ID.

4. To remove a message, use `deleteAChatbotMessage`. Its path is the same one used for editing, and the method is DELETE.

With the base URL included, the three calls are:

```
POST   https://api.zoom.us/v2/im/chat/messages
PUT    https://api.zoom.us/v2/im/chat/messages/{message_id}
DELETE https://api.zoom.us/v2/im/chat/messages/{message_id}
```

5. Check scopes before implementing any of them. A scope is a named permission for calling the API. The reference notes that Zoom defines scope names per operation and frequently uses granular names, and it directs developers to the Zoom API Hub operation page for the exact scopes. For a chatbot that sends, edits and deletes messages, that means looking up three operations.

6. To see the official definition behind the inventory, open the canonical OpenAPI JSON at https://developers.zoom.us/api-hub/chatbot/methods/endpoints.json.